Marco manages a chain of bike shops and wants Claude to read stock levels from an inventory service that Claude Tag doesn't list. His first plan is to type in the login he uses every morning.

A custom connector, which links Claude Tag to any service with an HTTP API, calls for something else. Marco needs three things from the service before filling out the form:

* A service-account credential (an API key, token, or OAuth client), not his personal login
* The API host, for example `api.example.com`
* How the API authenticates, meaning which header or flow it expects

The third item decides the form's **Credential type**. If Marco is unsure which type to pick, the inventory service's API authentication docs show the expected header or flow.